**Ensuring a trial and its data comply with ICH GCP**

A trial must be performed, and its data generated, documented (recorded) and reported, in compliance with International Conference on Harmonisation Good Clinical Practice (ICH GCP) and the applicable regulatory requirements. All the planned and systematic actions established to ensure this go under one name in Section 1.46 of the ICH E6 guidance. As cited in the Phase 2 and 3 protocol template of the clinical-trial-protocol skill in Anthropic's anthropics/healthcare repository, that name is quality assurance (QA).